Deploying a scheduled legal agent through the Claude Managed Agents API is documented in five cookbooks in Anthropic's Claude for Legal repository, one directory for each agent: `diligence-grid`, `docket-watcher`, `launch-radar`, `reg-monitor` and `renewal-watcher`. The material spans `agent.yaml`, leaf-worker subagents, examples of steering events and security notes written per agent. The folder containing all five is `managed-agent-cookbooks/`.